Every night, a language-tutoring service runs a job that finds out which schools still pay for their own Claude usage. After an engineer edits the identity setup, each call in the job fails with `401`.

The job uses the status check of Linked billing, `GET /v1/user_profiles/{id}`, in Claude Platform OAuth (beta). That call expects an access token for the app's operator service account, obtained through Workload Identity Federation. It returns `401` when the credential is missing or invalid, and also when the federation rule behind the token doesn't grant the `workspace:developer` scope. The unlink endpoint, `POST /v1/user_profiles/{id}/unlink`, refuses with `401` for the same reasons.

The engineer confirms that a valid token is being sent, then looks at the rule that issued it. `workspace:developer` is the default scope for a federation rule, so an edit that dropped it would explain the failures. A token from a rule granting that scope removes that cause.